**How to Import an RBAC Group into Terraform and Later Destroy It**

These steps apply to `anthropic_beta_rbac_group`, the resource in the beta Anthropic Terraform provider that manages an RBAC (role-based access control) Group in an Anthropic organization.

**1. Import the group.** A group that already exists can be brought under Terraform with the `terraform import` command. The command takes the resource address and the group's ID:

```shell
terraform import anthropic_beta_rbac_group.example_beta_rbac_group '<rbac_group_id>'
```

**2. Check where the group came from.** The read-only attribute `source_type` reports how the group was created. It reads `"direct"` for a group created directly, for example in the organization's admin settings, and `"scim"` for a group provisioned by the identity provider. No other values are available.

**3. Turn off deletion protection before removing the group.** Destroying or replacing the resource deletes the RBAC group, so Terraform refuses both actions while the optional Boolean argument `deletion_protection` is `true`. It defaults to `true`, which means a configuration that never mentions the argument is protected. Set it to `false` in the resource block, shown here with a sample group name:

```terraform
resource "anthropic_beta_rbac_group" "example_beta_rbac_group" {
  name                = "Engineering"
  deletion_protection = false
}
```

**4. Apply that change first.** The new value has to be applied before the destroy or replacement is attempted.

**5. Destroy or replace the group.** Once `deletion_protection` has been applied as `false`, Terraform no longer refuses the operation.